**Continuing a conversation after `mcp_tool_listing`**

An `mcp_tool_listing` block records the tools that a Model Context Protocol (MCP) server returned to the Messages API's MCP connector, under the `mcp-client-2026-09-15` or `mcp-client-2026-11-21` beta header. To continue the conversation, send the assistant message containing it back unchanged, and keep sending the same beta header. The API then works from the recorded list and doesn't ask the server for its tools again.